A developer who wants async tools for a Claude Managed Agents session adds one field to the Go request that starts it. The innermost value is `&anthropic.BetaManagedAgentsSessionAsyncToolsEnabledParams{}`. That pointer is assigned to `OfEnabled`, a variant of the union type `anthropic.BetaManagedAgentsSessionAsyncToolsParamsUnion`. The union in turn is the value of `AsyncTools` in `anthropic.BetaSessionNewParams`, next to `Agent`, `EnvironmentID` and `Title`, and the completed struct is passed to `client.Beta.Sessions.New`.